**Q: I want to match a Bedrock agent's creator to an IAM user who may have been renamed since. The ID is the safer field for that than the ARN, correct?**

Correct. The `anthropic_beta_bedrock_agent` data source in the Anthropic Terraform provider gives two fields under `created_by.iam_user_actor`. The `arn` field is the IAM user's ARN at the time of the request, and `iam_user_id` is the user's unique ID. Renaming an IAM user changes its ARN but leaves its ID alone. After a rename, then, the recorded `arn` will differ from the user's current ARN, while `iam_user_id` still matches.